Lena's platform team has a house rule of building long-lived tooling only on features that have left beta. For that reason she postponed a TypeScript script to manage where her organization's telemetry is delivered, while a colleague's older prototype still uses the beta version.

Version 1.22.0 of the Anthropic TypeScript SDK, released on 2026-12-16, added support for telemetry destinations outside beta, so Lena can write her script against the generally available API. The release also changed the beta telemetry destinations resource that the prototype uses. That resource stopped sending a beta value by default, its deprecated fields were removed, and it was given the same fields as the generally available API. After an upgrade to 1.22.0 or later, the prototype must stop reading the removed fields. Because the fields now match, both scripts can read the data the same way.